**Cache read multipliers by Claude model**

*I'm writing a billing estimator that supports several Claude models. Which percentage should I store for prompt cache reads?*

Store a value per model, since no single figure holds for all of them. A prompt cache read is priced as a share of the model's base input price, in three tiers:

- **2.5%:** Claude Fable 5.2, Claude Mythos 5.2, Claude Fable 5.1, and Claude Mythos 5.1
- **5%:** Claude Opus 5.6, Claude Opus 5.5, Claude Sonnet 5.6, and Claude Sonnet 5.5
- **10%:** other models

As a test case for your estimator, Claude Sonnet 5.6 has a base input price of $2 per million tokens, and 5% of that gives its cache read price of $0.10 per million tokens.